# Outcomes in Claude Managed Agents: status, platforms and header

An outcome in Claude Managed Agents describes the end result that a session should produce and how its quality is measured. A grader, which the harness provisions automatically, checks the agent's work against a rubric, a markdown document of scoring criteria. The grader's feedback returns to the agent, which revises and is evaluated again until the outcome is met or the iterations run out.

## Release status

Outcomes are a beta feature, and no model is an exception. Whether the agent runs on `claude-opus-5-5`, `claude-sonnet-4-6` or `claude-haiku-4-5-20251001`, the status is the same.

The feature is reached through the Managed Agents API. That API is itself in beta, and every model it supports can work with outcomes. A developer who already has a model running under Managed Agents therefore does not need to switch models to add an outcome.

## Platforms

Three platforms offer outcomes, each with beta status:

- the Claude API
- Claude Platform on AWS
- Claude Models on Google Cloud (Anthropic managed)

## The beta header

On Claude Platform, a beta header is the means of reaching experimental features and new model capabilities ahead of their arrival in the standard API. The header value that outcomes require is `managed-agents-2026-04-01`. It carries the name of Managed Agents rather than of outcomes, and it is the only value listed as required for the feature.

With that header in use, an outcome begins when the application sends a `user.define_outcome` event to the session.